**"Server message" and "Marketplace auto-update" rows in Claude Code 2.1.329**

"Server message" is a row on a server's page in `/mcp`. It shows the JSON-RPC error message of a remote HTTP MCP server that refuses the connection. "Marketplace auto-update" is a row in `/status` that names managed marketplaces that get no automatic updates and explains why. Claude Code added both rows in version 2.1.329 on November 19, 2026.